**About 600 lines to connect Sentry to an agent**

Roughly 600 lines of TypeScript make up the server that links Sentry errors to Claude Managed Agents sessions in one of Anthropic's examples. Issues arrive at a webhook route, and each issue gets a single `sessions.create` call. The agent has only one custom tool, so a loop in the server answers its calls. A Sentry OAuth login helper completes the set. This server is the host of the sentry-autofix quickstart, under `managed-agents/sentry-autofix` in the anthropics/claude-quickstarts repository.